`zoom/appssdk` is the NPM package for the Zoom Apps SDK, according to the list of official Zoom repositories in the partner-built Zoom plugin (part of Anthropic's `knowledge-work-plugins` repository). Next to it, the list names three general Zoom Apps samples. `zoomapps-sample-js` is a Hello World Zoom App written in vanilla JavaScript, `zoomapps-advancedsample-react` is an advanced React sample, and `zoomapps-workshop-sample` is a getting-started workshop. All four are published by Zoom under github.com/zoom.